**Field order from Claude Mythos Preview doesn't match what the schema rules describe. And does the web search citations note apply to me?**

Neither one describes your model. The property order in the general structured outputs schema rules and the note on citations with web search both cover only models later than Claude 5.5.

Claude Mythos Preview and models numbered 5.5 or lower write properties in the order that your schema lists them, required or optional. Claude can skip an optional property and can't return to it after writing a later one. Listing optional properties last helps:

```json
{
  "type": "object",
  "properties": {
    "title": { "type": "string" },
    "subtitle": { "type": "string" }
  },
  "required": ["title"],
  "additionalProperties": false
}
```